**In my agent logs, every Claude API bash call looks alike. Reading a file, pushing to git, posting to an API: all just strings. Is that a logging problem on my end?**

Your logging is fine. A bash call always reaches your harness (the code that handles Claude's tool calls) as one opaque command string, and it has that same shape no matter what the action is.

The shape of a tool call sets the limit on what the harness can do with it. A dedicated tool call is specific to one action and carries typed arguments for that action. If sending mail is a `send_email` tool, the harness knows which action it has received and can intercept, gate, render, or audit it. To make an action stand out in your logs, give it its own tool.